**The launch-your-agent build sequence as a timeline**

Anthropic's launch-your-agent skill for Claude Code helps a technical founder build an agent on Claude Managed Agents. Its interview reference, `references/interview.md`, orders the work under the rule "v0 first, upgrades after", where v0 is the first launched version and larger features are planned as v1, v2 and so on. The sequence has six steps.

1. **Light open and interview.** Claude is told to begin with a warm welcome, 2–3 examples and an open question, and to let the founder explain before it steers. Boundaries come up only in context. The design is read back as a brief containing a primitives table, a v1/v2 section and an eval table, and the founder approves it through AskUserQuestion.
2. **Stage.** Payloads are validated, the resumable launch sequence and `LAUNCH.md` are written, and `ant`/curl are checked. None of this uses the API key. The brief has already named the credentials to fetch (the API key and any connector token or webhook), so the founder collects them in parallel.
3. **Launch v0.** The agent goes live for its first run.
4. **While it runs.** Claude keeps working on the build files during the session.
5. **Grade and iterate.** Results are judged and the agent is revised.
6. **Make it theirs.** The build is handed over.

The last action in step six is invoking `/wrap-up`, which owns the close. It reopens the overview page, presents a recap table of the primitives, shows the run log, proposes 1–2 tailored extensions and performs a hygiene sweep.